An IT administrator named Grace keeps an inventory of what each Claude plugin at her travel company exposes. A marketing colleague has requested one, and Grace needs the tool count and a sense of how the tools divide up.

The plugin is Funnel, listed in the Claude marketplace for cross-channel marketing analytics. Its listing names 24 tools. Thirteen of them begin with the prefix `measurement_`, including `measurement_get_performance_report`, `measurement_run_forecast_what_if` and `measurement_create_media_plan`. The other 11 have no such prefix; examples are `query_data`, `list_workspaces` and `search_tools`.

For her inventory, Grace records Funnel with 24 tools in total, 13 carrying the `measurement_` prefix and 11 without it, so the prefixed group makes up just over half of the list.